Can you count on the model seeing every line of a 5 MiB tool reply? On self-hosted Claude Managed Agents, you can't. A reply of that size from a Model Context Protocol (MCP) server, a service that provides agent tools, sits below the 8 MiB threshold and is not refused for its size. The model may nonetheless read only some of it, because the platform shortens long results.